A pipeline can't authenticate to the Claude API through federation until its service account, issuer and rule exist, so something has to create them first. One option is the Anthropic Terraform provider: declare `anthropic_service_account`, `anthropic_federation_issuer` and `anthropic_federation_rule`, then apply them once from a terminal. Before that apply, an organization admin signs in by running `ant auth login --profile admin --scope org:admin`.